**The `-base-url` flag of `cma-server-admin bootstrap`**

`-base-url` tells `cma-server-admin bootstrap` the address where your workers reach a self-hosted Claude Managed Agents server. For workers on the machine that runs the quickstart stack, the value is `http://127.0.0.1:8400`. For workers on another machine, it is the `https` address of the TLS proxy that you put in front of the server. The admin CLI calls the server at this same address, so run it on a machine that can reach it.

```bash
echo "$ANTHROPIC_API_KEY" | ./cma-server-admin bootstrap \
  -base-url http://127.0.0.1:8400 -name my-env -key-file -
```